Does a long-running agent still need to be told when to check in with its user? Scaffolding of this kind, meaning prompt text added to force interim status messages, might read:

```text
After every 3 tool calls, summarize progress
```

Try removing that instruction when the agent runs on Claude Opus 4.8. Throughout a long agentic trace, which is an extended run of agent work, Claude Opus 4.8 supplies user-facing updates that are both more regular and better in quality.